Owen, a research technician, notices that Claude speeds up his data cleanup only while he sits at the keyboard feeding it one instruction after another. As soon as he goes back to the bench, progress stops. AI Fluency for Scientists (beta), a Claude Academy course, names the cause: in a chat the person directs every step, so the AI saves time only while that person is present. Working agentically is the alternative, and it means handing over a whole workflow and knowing how to check whether the result can be trusted. The part "Learn to work agentically" leaves Owen with a tested skill that does some of his work his way, and an agent reporting weekly on his field.